A 400 `invalid_request_error` is what the Claude API returns for every Claude Fable 5.2 request from an organization or workspace running under a legacy zero data retention (Legacy ZDR) arrangement. Claude Fable 5.2 requires 30-day data retention, and it's unavailable under Legacy ZDR unless Anthropic expressly authorizes it. An organization that runs Claude Opus 5.5 under Legacy ZDR has two ways to prepare before switching models: enable 30-day retention for a workspace, or contact its Anthropic account team.